Monthly API credits, which can be claimed on a Claude Max, Ultra or Team plan, are affected when that plan is refunded. From the refund onward, no new credits arrive. The credits already received are not taken away: they remain usable until they expire. They cannot be refunded, however, so the only way to get value from the remaining credits is to use them before their expiry.